The server name you chose for a Model Context Protocol (MCP) server, such as `sentry`, labels that server's tool calls in Claude's output in Claude Code. This gives you a way to check a server after signing in to it. Ask Claude something that needs the service:

```text
What Sentry projects do I have access to?
```

Tool calls marked `sentry` in the output show that Claude is using the server.